# Code review: a shell script that provisions Claude Tag Bundle credentials

The script under review adds a bearer credential to a Claude Tag Bundle through the beta Create Bundle Credential endpoint. A credential is a secret that the Bundle holds for an outside service, and the bearer type sends fixed headers.

```bash
status=$(curl -s -o out.json -w '%{http_code}' \
  https://api.anthropic.com/v1/organizations/claude_tag/bundles/$BUNDLE_ID/credentials \
  -H 'Content-Type: application/json' \
  -H 'anthropic-version: 2026-10-21' \
  -H 'anthropic-beta: experimental-claude-tag-2026-10-21' \
  -H "Authorization: Bearer $ANTHROPIC_API_KEY" \
  -d '{"allowed_hosts": ["api.example.com"], "auth": {"headers": [{"name": "Authorization", "value": "Bearer YOUR_TOKEN"}], "type": "bearer"}, "display_name": "Internal billing API"}')
[ "$status" = 200 ] || echo "failed: $status"
```

**Headers: approved.** The call sends JSON, pins `anthropic-version` to `2026-10-21`, and names the beta `experimental-claude-tag-2026-10-21`.

**Two `Authorization` values: correct, but add a comment.** The `-H` one carries `$ANTHROPIC_API_KEY` to Anthropic. The one inside `auth.headers` is the secret for `api.example.com`, and its `value` must be the whole header value including the scheme, as `Bearer YOUR_TOKEN` is here.

**Failure output: change requested.** Printing the status hides the cause, since many of this endpoint's errors share 400. The specific code is the value of `error.details.error_code`. The endpoint may also return the Claude API's general HTTP errors, so keep the status in the message and tolerate a missing code:

```bash
if [ "$status" != 200 ]; then
  code=$(jq -r '.error.details.error_code // "none"' out.json)
  echo "failed: $status $code"
fi
```

**Looping over many services: change requested.** The follow-up plan is to run this call once per service. Stop the loop on `credential_limit_exceeded` (HTTP 400), which means that the Bundle is full and holds as many credentials as it can. Only a create returns that code, so the check belongs in this script.